The `post-session` hook of a Claude Code self-hosted runner (public beta, Team and Enterprise plans) runs before workspace teardown, and the variables it can read include:

- `CLAUDE_RUNNER_SESSION_ID`: session ID, tagged `session_...` form
- `CLAUDE_RUNNER_SESSION_UUID`: the same ID as a canonical UUID
- `CLAUDE_RUNNER_EXIT_REASON`: how the session ended
- `CLAUDE_RUNNER_WORKSPACE_PATHS`: colon-separated absolute working-tree paths, empty for zero-repo sessions
- `CLAUDE_RUNNER_DEBUG_LOG_PATH`: the debug log, still on disk while the hook runs
- `CLAUDE_RUNNER_API_BASE_URL`: Anthropic API base URL for session-scoped calls
- `GIT_CONFIG_COUNT`, `GIT_CONFIG_KEY_n`, `GIT_CONFIG_VALUE_n`: git settings the runner fixes for the hook's git (v2.1.280 or later)